Cold outreach, proposals and social media are the three contexts that brand guidelines from the Brand Voice plugin should always address when describing how tone changes. Brand Voice is a plugin by Tribe AI for Claude Cowork, and its guideline template holds that voice is constant while tone flexes by context. More contexts can be listed, since these three are stated as a minimum. The requirement appears in the template's usage notes and applies to the tone matrix.